**Q: More effort equals better answers, so for production I'd hardcode the top level. Any reason not to?**

The extra tokens at `max` effort frequently buy little. On Claude Fable 5.2 and Claude Mythos 5.2, `max` optimizes for capability without regard to token cost, so it runs slower and costs more than `xhigh`, often for only a small gain. Keep it for two cases on those models: measuring the model's ceiling, and the rare task where time and tokens don't matter. Claude Sonnet 5.6 carries a similar warning, since `max` can consume many more tokens with no gain at all. If its default of `medium` falls short, try `high` and `xhigh` before reaching for `max`.